A nonprofit's grant-writing tool stores a row for every agent job, and the developer needs a column recording why the agent paused. So far he has guessed from the wording of the last message, which is unreliable.

Claude Managed Agents states the reason directly. Each `session.status_idle` event on a session's stream has a `stop_reason.type` with one of four values:

| Value | Meaning |
|---|---|
| `requires_action` | The agent is waiting on a client-side event, such as a tool confirmation or custom tool result. |
| `retries_exhausted` | Terminal failure; `sessions.retrieve()` gives the error state. |
| `end_turn` | Normal completion. |
| `budget_reached` | The spend cap was hit and the session paused; changing or removing the `budget` resumes it. |

In TypeScript, he can store `event.stop_reason.type` whenever `event.type === 'session.status_idle'`. Of the four, only `end_turn` should be logged as an ordinary finish, and only `requires_action` keeps the event loop going.